Empty access logs on an MCP server, combined with a "Couldn't reach" error in claude.ai, can mean that Claude never sent an HTTP request at all. Connector traffic originates from Anthropic's infrastructure and travels across the public internet, so Claude looks up the hostname first and inspects every address in the answer. If any of them isn't globally routable, the attempt ends there. This hostname validation step in claude.ai connectors happens ahead of all HTTP traffic.